For an on-call runbook, Hannah wants a ready-to-paste command that resumes sending Claude's spans to her team's observability collector after an outage. Her fintech company accesses Claude through Google Cloud (Anthropic managed).

The collector is registered as a telemetry destination, an OTLP/HTTP endpoint receiving OpenTelemetry spans, and Update a Telemetry Destination is the call that changes its state. The curl pattern on Google Cloud (Anthropic managed) is:

```bash
curl https://claude.googleapis.com/v1/projects/$ANTHROPIC_GOOGLE_CLOUD_PROJECT/locations/global/claudeOrganization/invoke/v1/organizations/telemetry_destinations/$DESTINATION_ID \
    -H 'Content-Type: application/json' \
    -H 'anthropic-version: 2026-10-21' \
    -H "Authorization: Bearer $(gcloud auth application-default print-access-token)" \
    -d '{}'
```

Pasting it unchanged isn't enough: a real update has to send at least one field, so `{}` must be replaced. Hannah's runbook version ends with `-d '{"state": {"type": "enabled"}}'`, which starts deliveries again and doesn't reset `delivery_health`. She notes that `ANTHROPIC_GOOGLE_CLOUD_PROJECT` and `DESTINATION_ID` (an ID beginning `tdst_`) must be set first.